Bids at a livestock auction close within seconds, and the auction house asks whether Claude could watch the clerk's desktop program and key in each one live. The same developer also needs the program's menus checked after every update.

The second job is the better match for the computer use tool. Its latency might be too slow compared with a person operating the computer directly, so it suits use cases where speed isn't critical, such as automated software testing or background information gathering, run in trusted environments. An overnight pass through the menus fits that description.

Live bidding also demands exact figures. Claude should not be used for tasks requiring perfect precision or sensitive user information without human oversight. Even for the overnight tests, the developer should always carefully review and verify Claude's actions and logs.